**Q: I found a file called the Query Routing Playbook in the Zoom plugin for Claude. What is it for?**

It is a reference file of the `zoom-general` skill in the partner-built Zoom plugin, which lives in Anthropic's knowledge-work-plugins GitHub repository at `partner-built/zoom-plugin/skills/general/references/query-routing-playbook.md`. The plugin helps Claude plan, build and debug Zoom integrations. The playbook tells Claude to use `zoom-general` as the routing and orchestration layer, which means that this skill decides which specialized skills a request needs and in what order. It also sets a limit: "Do not implement product-specific logic in `zoom-general` if a specialized skill exists." An OAuth question, for instance, is routed to `zoom-oauth`.